**Walkthrough: from startup to the second turn of an astronomy tutor (Claude Messages API, Python)**

An explicit cache breakpoint is a `cache_control` field placed on a single block, and it tells the Claude API to cache the prompt up to that point. A tutoring app uses breakpoints at two moments.

**Step 1: at startup.** Define the system prompt once, with the breakpoint on its text block, and send it with a zero output budget and a placeholder message. The placeholder carries no marker, because an entry keyed to it would be missed by real requests.

```python
import anthropic

client = anthropic.Anthropic()

SYSTEM_PROMPT = [
    {"type": "text", "text": "...long system prompt", "cache_control": {"type": "ephemeral"}}
]

client.messages.create(
    model="claude-opus-5-6",
    max_tokens=0,
    system=SYSTEM_PROMPT,
    messages=[{"role": "user", "content": "warmup"}],
)
```

**Step 2: during the conversation.** Real calls keep `claude-opus-5-6` and `system=SYSTEM_PROMPT`, raise `max_tokens` to a working value such as 1024, and send the student's text. To cache the history too, write the last user message's `content` as a list of text blocks and mark its final block.

```python
response = client.messages.create(
    model="claude-opus-5-6",
    max_tokens=1024,
    system=SYSTEM_PROMPT,
    messages=[
        {"role": "user", "content": "How many planets orbit the Sun?"},
        {"role": "assistant", "content": "Eight planets orbit the Sun."},
        {
            "role": "user",
            "content": [
                {
                    "type": "text",
                    "text": "Which one is farthest away?",
                    "cache_control": {"type": "ephemeral"},
                }
            ],
        },
    ],
)
```

The request now holds two breakpoints: one on the system prompt, one at the end of the conversation. On the next turn the marker moves to the newest final block, and earlier blocks are not marked again.

**If the tutor later gains tools.** Put `"cache_control": {"type": "ephemeral"}` on the last entry of the `tools` array. That one marker caches the marked tool and all tools listed before it as a single prefix.